A turn in Claude Managed Agents (beta) begins with one `session.status_running` event, while event delta previews are reconciled for each model request. When the turn completes normally, every request emits this order:

```text
span.model_request_start
event_start
event_delta   (once for each text fragment)
agent.message (buffered)
span.model_request_end
```

The previewed part of that sequence is interleaved with the other buffered events on the connection, so unrelated events can appear between these lines.